A partnership between the Maryland State Innovation Team and Anthropic produced a free data platform for neighborhood development in Maryland. The state team did the building, with Anthropic as its partner, and the platform they delivered is called Maryland Community Compass. It is the State of Maryland's platform, and it can be added to Claude through the Claude marketplace.